**Reference card: routing environment calls in the Claude Managed Agents API**

Three URL shapes cover everything you can do to an environment, the reusable template that a Managed Agents session names through `environment_id`. The path selects the target and the HTTP method selects the operation.

| Path | Method | Effect |
| --- | --- | --- |
| `/v1/environments` | `POST` | Creates an environment |
| `/v1/environments` | `GET` | Lists environments, paginated with `limit` and `page` |
| `/v1/environments/{id}` | `GET` | Retrieves one environment |
| `/v1/environments/{id}` | `POST` | Updates it, for new containers only |
| `/v1/environments/{id}` | `DELETE` | Deletes it and returns 204 |
| `/v1/environments/{id}/archive` | `POST` | Makes it read-only, permanently |

`POST` appears three times, so an HTTP wrapper has to build its path with care. Without an ID it creates, with an ID it updates, and with `/archive` appended it puts the environment into a terminal state that has no unarchive call.

Code that needs a full inventory should page through the list with `limit` and `page`. Code that deletes should treat 204 as the success status.

In the TypeScript SDK, creation is `client.beta.environments.create`, which takes a `name` and a `config` object. You do not pass `managed-agents-2026-04-01` on this call, since the SDK adds it automatically:

```ts
const env = await client.beta.environments.create({
  name: "my_env",
  config: {
    type: "cloud",
    networking: { type: "limited", allow_package_managers: true, allow_mcp_servers: true },
  },
});
```

Here `limited` is the deny-by-default network policy. The two flags, both `false` by default, open it to package managers such as PyPI and npm and to the agent's configured MCP server endpoints.